**Q: I assumed the MCP server's token goes on the agent when I declare the server. I'm building a Claude Managed Agent in Go and can't find where to put it. What am I missing?**

The token doesn't belong on the agent. In Managed Agents, the agent declares the MCP server by name and URL with no auth. Credentials for that server live in a vault, a separate credential store, and each session attaches the vaults it needs through `VaultIDs`.

```go
// In anthropic.BetaAgentNewParams: no auth here
MCPServers: []anthropic.BetaManagedAgentsURLMCPServerParams{{
    Name: "github",
    URL:  "https://api.githubcopilot.com/mcp/",
}},
```

```go
session, err := client.Beta.Sessions.New(ctx, anthropic.BetaSessionNewParams{
    Agent:         anthropic.BetaSessionNewParamsAgentUnion{OfString: anthropic.String(agent.ID)},
    EnvironmentID: environment.ID,
    VaultIDs:      []string{vault.ID},
})
```

`VaultIDs` is a string slice in the Go SDK's beta API, so one session can attach one vault or several, holding credentials for the MCP server URLs that the agent declares.